**What do open workflow runs emit when the session runs out of budget? I track each run's state separately.**

Watch for `workflow_run.status_idle`. In Claude Managed Agents (beta), when a session reaches its budget (the hard spend ceiling set at creation) while workflow runs are open, each run that isn't already idle gets a `workflow_run.status_idle` event. A run that was idle beforehand doesn't get one from the pause, so your tracker shouldn't wait for an event from every run. These come in addition to the thread and session idle events with `stop_reason` `budget_reached`. After you change or remove the budget, each run that the budget paused gets `workflow_run.status_running`, while a run that an interrupt paused stays paused.